A graduate student writing about quantum computing has been copying claims from chats into a search engine, one at a time, to find out where they came from. Web search in Claude gives him the trail directly. With it enabled on a supported model such as Opus 4.8, asking about a topic that benefits from current information leads Claude to invoke a search tool and ground its response in content from the live web. Every such response includes citations, so he can verify the sources himself.

He enables it through the "+" button in the lower left corner of the chat window by selecting "Web search" (the new Claude experience has no toggle). To make sure Claude searches, he can add "Search the web" to his prompt. Occasionally a website link may not function.